The identifier `aws-external-anthropic` has three jobs on Claude Platform on AWS. It begins the base URL, `aws-external-anthropic.{region}.api.aws`, where Claude API paths of the form `/v1/{endpoint}` are served. It is the service name used in SigV4 signing. It is also the namespace for IAM actions, and permissions need two STS actions on top of that namespace. On Amazon Bedrock, the service name and namespace are `bedrock-mantle` for the `bedrock-mantle` integration and `bedrock` for the `bedrock-runtime` integration.